Two Claude Managed Agents features, MCP tunnels and dreaming, are in a research preview. This stage is more limited than the beta that covers Managed Agents itself, Anthropic's harness for running Claude as an autonomous agent. The beta can be used with cloud or self-hosted sandboxes without applying, whereas these two features are enabled only after you request access. The request form is at https://claude.com/form/claude-managed-agents.